**Checking that Claude Desktop on 3P policy applies to Code**

After deploying a configuration for Claude Desktop on third-party (3P), an administrator verifies that it reaches Code, the embedded Claude Code interface. The check needs a test device with Claude Desktop at version 5.1231.0 or newer and a freshly started Code session. A session that displays no warning may nonetheless be missing some of the policy, because Claude Code can omit parts silently. The text to watch for is `Your organization's policy isn't fully applied on this computer`.